The Finance plugin for Claude supports six kinds of work, according to its marketplace listing: month-end close, journal entry preparation, account reconciliation, financial statement generation, variance analysis and SOX (Sarbanes-Oxley) audit workflows. It assists with the full close cycle, from booking accruals to generating the P&L (profit and loss statement). The listing attaches a warning: "All outputs should be reviewed by qualified financial professionals before use in reporting or filings."